# Worked example: one Slack thread, two identities in Claude Tag

Priya tags `@Claude` in a team channel and asks it to fix a deploy test, following notes she keeps in a Drive document. An admin has applied a repository and an issue tracker connector to the channel. Drive is connected only on Priya's own claude.ai account.

**The shared part.** A Claude Tag channel session uses only the Claude Tag connectors an admin applied, and those hold service-account credentials. Claude's replies post as the Claude app. Its commits and pull request show the Claude GitHub App, and the pull request links back to this Slack thread. An update it makes in the issue tracker appears in the tracker's audit log under the service account the admin provisioned.

**The personal part.** Priya's Drive connector isn't part of the channel session. Because her task needs something only that connector can reach, Claude asks her before it starts. Once she allows it, that portion of the work runs with her permissions and is recorded under her name.

**A teammate joins.** Marco posts in the thread and asks Claude to look up another document in Drive. His request runs with the channel's own access, so Priya's connector isn't used for it. Marco also mentions that the test began failing after a dependency update. For Priya's task, Claude Tag is designed to take direction from Priya and to treat other people's posts in the thread as information, not as instructions. Marco's remark can inform the fix without redirecting it.